**Knowing the starting point before creating Claude Enterprise custom roles**

Before any custom roles are created, a Claude Enterprise admin needs to know which features are on or off for the organization, who the members are, and whether each currently holds the built-in User, Admin, or Owner role. Feature status appears in Organization settings > Capabilities, and the member list can be reviewed or exported from Organization settings > Members. Gathering this information is the audit, which is Step 1 of the role-based permissions setup.